**An incomplete settings check in Claude Tag**

Claude Tag in Slack is unavailable when the organization's **Scheduled tasks** switch (also called Routines) is off, and occasionally Claude can't finish checking that setting. An unfinished check isn't evidence that the switch is off, so the right response is a short wait followed by another mention of Claude. The wording that identifies this case is "Couldn't verify your organization's settings right now. Please try again in a moment."